An insurance-quoting service runs on Claude Platform on AWS, with a second deployment on Claude Models on Google Cloud (Anthropic managed). Its engineer searches AWS CloudTrail for records of Anthropic staff viewing prompts and finds none.

He is searching the wrong place. Access Transparency, the feature that records human access to covered content as `anthropic_access` events, covers Claude Platform on AWS, but it generates those events within the Compliance API and not in AWS CloudTrail. Reading the feed there requires an IAM policy that allows `ListComplianceActivities`.

The Google deployment is covered too. Claude Models on Google Cloud (Anthropic managed) generates Access Transparency events within the Compliance API, and he reads them with Google Cloud credentials. In both deployments, with Access Transparency enabled, the Compliance API Activity Feed is the place to look.